A graduate student ran several trial groups of requests through Claude while tuning a prompt for coding survey answers. The trials are of no further use, and she wants one of them gone. In the Claude API's beta Message Batches API, each group of Message creation requests is a Message Batch, and a batch is deleted with the DELETE method on its own path:

```
DELETE /v1/messages/batches/{message_batch_id}
```

She replaces `{message_batch_id}` with the ID of the trial batch. The HTTP method deserves attention, because GET on this same path retrieves the batch. Deleting is also a separate operation from canceling, which uses `POST /v1/messages/batches/{message_batch_id}/cancel` and is available any time before processing ends.